YAML lets a string be written with or without quotes, so a bash parser for a Claude Code plugin's settings frontmatter may receive a value wrapped in double quotes. Piping it through `sed 's/^"\(.*\)"$/\1/'` strips them. The complete example in the plugin-settings skill's parsing-techniques reference, from Anthropic's plugin-dev toolkit, adds this extra `sed` stage for the string field `mode` alone, and leaves it out when extracting the boolean `enabled` and the number `max_size`.